Someone reviewing v4 in a hillclimb `report.html` first meets a markdown explanation, then the edits themselves. The edits come in two sets: v4 against v3, taken from `change.patch`, and v4 against the baseline, recomputed from snapshots. Both sets are arrays whose elements pair a `rel_path` string with a `unified_diff` string. In the hillclimb/v2 `state.json`, these belong to the version's `Variant` object as `diffs.incremental` and `diffs.cumulative`, with the explanation stored in `change_rationale`.

```ts
{ rel_path: string, unified_diff: string }   // one element of either array
```